While building a desktop tool that summarizes field notes for surveyors, a developer found a handy class inside the Anthropic C# SDK through his editor's autocomplete. It was marked public, appeared in no documentation, and saved him some work. After a minor upgrade of the `Anthropic` NuGet package, his project stopped compiling at exactly that class.

The SDK's versioning policy allows this. The package generally follows Semantic Versioning (SemVer), where breaking changes normally wait for a major release. One exception covers library internals that are technically public but are not intended or documented for external use: these may change incompatibly in a minor version. Being reachable from C# code does not put a type under the usual compatibility convention.

The fix is to rewrite that code against the documented surface, such as `AnthropicClient`, `MessageCreateParams` and `client.Messages.Create`, and to look up methods and parameters in the C# API Reference.